Enforce mode in the pull request review crew (`pr-review-crew`, anthropics/claude-quickstarts) depends on branch protection or a ruleset for the default branch. That rule must require the check `review-crew / people`, with GitHub Actions as its source, and must have "Require branches to be up to date before merging" turned on. The reason is that the crew counts people from GitHub's list of the pull request's changed files. A branch that is behind can merge changes missing from that list, such as edits to a file that an earlier merged commit moved.